`run_tool` is a Python function that routes Claude's Text Editor Tool requests to the developer's own file code. It checks the tool name, reads the command and dispatches. The name below belongs to version `text_editor_20250728` for Claude 4 and later, and `text_editor_tool` is the developer-provided implementation. Branches for `create` and `insert` are also required.

```python
def run_tool(tool_name, tool_input):
    if tool_name == "str_replace_based_edit_tool":
        command = tool_input.get("command", "")
        if command == "view":
            path = tool_input.get("path", "")
            return text_editor_tool.view(path)
        elif command == "str_replace":
            path = tool_input.get("path", "")
            old_str = tool_input.get("old_str", "")
            new_str = tool_input.get("new_str", "")
            return text_editor_tool.str_replace(path, old_str, new_str)
        # ... handle other commands
```